**We're new to Claude Design. What does a feature's path from idea to code look like, and who does what?**

Take a notification center with filtering and bulk actions as the example. A product manager starts by describing the feature to Claude in a conversation. Claude produces a first prototype using the organization's design system, which holds its colors, type and components in one place in Claude. A designer then refines the result on the artboards, each of which holds one screen.

Next, the PM shares the design for an asynchronous review, and teammates play the prototype and leave comments. Finally, an engineer opens the design in Claude Code and asks Claude to implement it.